A tenants' advice charity has two collections for its Claude helper to draw on: housing court rulings for caseworkers, and financial reports for its treasurer. The developer wonders whether a model tuned to each subject exists.

For search by meaning, the texts become embeddings, which are numerical vectors. Anthropic does not offer an embedding model, but the third-party provider Voyage AI has domain-specific ones. Legal tasks go to `voyage-law-2`, and finance-related tasks go to `voyage-finance-2`. More domain-specific training data generally produces better in-domain embeddings, which is the reason to consider them.

In Python with the `voyageai` package, the model name changes per collection:

```python
import voyageai

vo = voyageai.Client()
rulings = ["Text of a ruling"]
reports = ["Text of a financial report"]

ruling_embds = vo.embed(rulings, model="voyage-law-2", input_type="document").embeddings
report_embds = vo.embed(reports, model="voyage-finance-2", input_type="document").embeddings
```

Search questions are embedded with `input_type="query"`.